A real-estate analysis script crashes with a 400 when a slow property lookup finally reports back, and it stops following the rest of the job. The script serves custom tools (functions the client runs for the agent) in a Claude Managed Agents (beta) session with dynamic workflow runs. The server can refuse a `user.custom_tool_result` that arrives after it archived the call's thread, the context-isolated event stream an agent runs in. The loop should catch the refusal, log the message and continue. In Python, where `event` is the `agent.custom_tool_use` event:

```python
try:
    client.beta.sessions.events.send(
        session.id,
        events=[{
            "type": "user.custom_tool_result",
            "custom_tool_use_id": event.id,
            "content": [{"type": "text", "text": result}],
        }],
    )
except anthropic.BadRequestError as error:
    print(f"Answer to {event.name} refused: {error.message}")
```

TypeScript code tests `error instanceof Anthropic.BadRequestError`, rethrows any other error, and logs `error.message` for the refusal.